**Q: Quick version, please. What does Claude Cowork do, start to finish, in the Claude Academy nonprofit hiring tutorial?**

Three stages are covered in "Hire and onboard a new team member with Claude," where an operations manager fills a development associate role:

1. Before the hire, Claude builds the hiring packet, made up of the job post, interview guide and screening rubric.
2. After the hire, Claude plans the first 90 days, beginning with paperwork and setup ahead of day one.
3. With the associate on the team, Claude answers her question about keeping a donor's gift card, drawing on the handbook.

All three happen with Claude Cowork, from the open role through the first 90 days.